An organization with an existing Anthropic commitment can put that commitment toward a DevSecOps platform sold through the Claude Marketplace. The option depends on the commitment already being in place. GitLab is a product that can be purchased this way, as its marketplace listing explains under the heading "How to buy GitLab."